**Q: My samples mix 10x v2 and 10x v3, and some were sequenced deeper than others. I assume any technical difference like that means I need sysVI?**

Not according to the sysVI reference in the scvi-tools skill of Anthropic's bio-research plugin. For 10x v2 versus 10x v3, its recommendation is "scVI (usually)", meaning standard scVI is the normal choice, though the qualifier leaves room for exceptions. For different sequencing depths, it recommends scVI with covariates, that is, extra variables passed to the model during setup. Plain scVI is also the recommendation for different samples produced with the same technology. The reference points to sysVI (System Variational Inference, which extends scVI) for larger gaps: 10x versus Smart-seq2, cross-study integration and atlas-scale integration.